**Comparison: the Quality Register when it is reachable and when it is not**

The Claude for Manufacturing plugin normally publishes its Quality Register, a live dashboard of nonconformances (NCRs), to the Claude artifact store. If the publish tools are unavailable in a session or a call fails, the skill does a fallback run: it shows the page in the conversation and says plainly that the dashboard was not updated. The live-dashboard rules spell out how two things differ when the register cannot be reached.

| | Register reachable | Register not reachable |
|---|---|---|
| Date in the banner | "since [date of the oldest record]" | "since [date unknown: the register was not reachable this run]" |
| User asks to close an NCR | The row's status becomes `closed`, with who said so and when, and the page is republished | The skill says the close was "not recorded" and the register was not updated |

**The banner.** It comes first on the page in every case. Its normal wording is "Tracks NCRs run through this plugin since [date of the oldest record]. Not your full quality library." Its job is to stop a manager from taking "3 open" as the complete total. The date slot survives a fallback run so that a reader can still see that there is a start date and why it is missing.

**The close.** When the register is unavailable, the skill must never report the NCR as closed. Even a recorded close has a limited reach: it is the user's decision, it changes the register only, and it leaves the NCR's state in the plant's quality system as it was. The skill is told to say that the NCR's owner closes the NCR itself.